A restaurant manager is hesitant about an offer of Anthropic shares until the seller emails him an official-looking document with the company's name, his own name and a number of shares printed on it. He takes the paper as proof that the investment is real and starts arranging the payment.

The document points the other way. Anthropic does not issue stock certificates to the general public, so anyone who provides one is very likely engaged in fraud. Scammers who falsely claim to offer access to prominent private technology companies sometimes issue fake stock certificates as evidence of a purported investment. Anthropic encourages anyone who receives this type of outreach to exercise extreme caution. For the manager, the certificate is a reason to halt the payment.